Tomás runs a two-person strategy firm and wants its webpage to look expensive. Telling Claude to "make it nicer" gives Claude little to aim at, and he is unsure what else to say.

Three prompting techniques improve the design of Claude's outputs. The first is to reference a quality benchmark, a named standard for the result to match, such as "top-tier consulting report" or "premium SaaS product." The second is to frame Claude as a domain expert, with a phrase like "approach this as a senior designer would." The third is to ask Claude to grade and refine its own output against high quality standards. Tomás might tell Claude the page should feel like a top-tier consulting report, then ask it to grade the draft and refine the weak parts.